# How the Claude Code install script reports a terminated install

A signal is a notification that can end a running process. During installation of Claude Code, the install script launches a step called `claude install`, and when a signal terminates that step the script reports it. The general form of the report is `Installation was killed before it could finish (exit code <N>)`, where `<N>` is the actual exit code.

One case receives extra text. On Linux, exit code 137 means the process received SIGKILL. On a host with little memory, the sender is usually the kernel's out-of-memory (OOM) killer, which acts once the system has run out of free memory. This is common on small VPS and cloud instances, where the visible sign is a `Killed` message. The script names the likely cause and then exits with code 137:

```text
Installation was killed before it could finish (exit code 137). This usually means the system ran out of memory.
```

The out-of-memory sentence is tied to both the code and the platform. Any other fatal signal produces the general message without it, and so does exit code 137 on macOS.

The message has a limited origin. It comes from the install script shared by macOS and Linux, which also handles installs inside WSL. A person using the native Windows install scripts never sees it.

The explanation also has a starting version. Before v2.1.200, the script exited with nothing beyond the shell's bare `Killed` line. Installer output from an earlier version can therefore show a terminated `claude install` step with no `Installation was killed before it could finish` text.